# Code review: two project skills for Claude Code

The pull request adds two skills. Each is a `SKILL.md` file with YAML frontmatter on top and instructions for Claude below.

**`.claude/skills/simplify/SKILL.md`**

```yaml
---
description: Simplifies changed code.
disable-model-invocation: true
---

Simplify the code that changed.
```

*Blocking.* The PR description says Claude should run this before each commit. Claude Code v2.1.286 or later gives Claude that instruction for a `verify` or `simplify` skill (docs and test changes excepted), but not when Claude is stopped from invoking the skill. Remove `disable-model-invocation: true`. Tell teammates as well that turning off `includeGitInstructions` drops this instruction, and takes the remaining built-in commit and PR instructions with it.

**`.claude/skills/summarize-changes/SKILL.md`**

```yaml
---
description: Summarizes uncommitted changes and flags anything risky. Use when the user asks what changed.
---

Look at the open files and summarize what changed.
```

*Change requested.* This wording leaves Claude to guess from open files. Use dynamic context injection so that the answer comes from the real working tree:

```markdown
## Current changes

!`git diff HEAD`

## Instructions

Summarize the changes above, then list any risks you notice.
```

Claude Code runs `git diff HEAD` and replaces that line with the command's output before Claude sees the skill content, so the instructions arrive with the current diff inlined.

*Before merging.* Test `summarize-changes` both ways. In a git project with a small edit, start Claude Code with `claude`. First ask something that fits the description, such as "What did I change?", to confirm that Claude invokes the skill automatically. Then type `/summarize-changes` to confirm direct invocation.